**Review of a firewall change request: closing `api.anthropic.com` after an MCP tunnel install**

*Proposed change:* "Our Claude Enterprise MCP tunnel is installed and the tunnel client is connected. Setup has finished its job, so remove the outbound rule for `api.anthropic.com`."

*Reviewer's comments:*

Please keep a way to open this path. The `setup` component of the tunnel stack (the set of components we deployed for the tunnel) reaches `api.anthropic.com` on 443 TCP on each run that uses a setup token, and that includes a later replacement of the CA, the certificate authority. The request assumes that setup runs once, and that does not hold. Running setup again is one of the setup repairs for MCP tunnels in Claude Enterprise, and revoking a CA that is unused is another.

There is a second reason to expect follow-up work. Setup keeps the domain and ID values that it was run with. If we learn next month that one of them is wrong, the stored value can be corrected after the fact, so a mistake there is not permanent.

Two conditions apply to any later run of setup with a setup token:

1. If our organization has a Claude IP allowlist, it covers setup tokens as well as connect tokens. Anthropic checks the address when setup runs, and setup fails with 403 when the address is missing. An Owner or Primary Owner adds the egress address of each cluster, host, or forward proxy.
2. If a forward proxy intercepts TLS, it has to pass the `anthropic-beta` header unchanged in setup's requests to `api.anthropic.com` and keep the `Authorization` header out of its logs.

*Decision:* changes requested.